# Worked example: deploying a Claude Enterprise MCP tunnel with kubectl apply

An engineer wants to deploy the MCP tunnel stack from plain manifests. `kubectl apply` requires the **Your own server certificate** option, in which the team runs a dedicated certificate authority (CA) and issues the proxy's certificate itself.

This tunnel already has a setup token, a credential whose holder can add CAs to the tunnel. The engineer therefore has an Owner revoke it before setting up certificates. Revocation leaves any CA that the token added, so the engineer prints the CA fingerprint of each existing install. That includes a stopped install and two that share one cluster. An added Docker Compose host uses its first host's CA. The Owner compares the list with **Certificates** on the tunnel's page, where a forward proxy's CA isn't expected.

One listed CA matches nobody's records. The two follow the procedure for revoking an unused certificate, which first checks for an old CA that an install still serves, and the check explains it. A CA that stayed unexplained would also have required the response for a compromised tunnel, whether or not the Owner revoked it.

With certificates ready, the engineer renders the verified chart from the directory that holds `values.yaml`:

```bash
helm template mcp-tunnel \
  oci://us-docker.pkg.dev/anthropic-public-registry/charts/tunnel:<chart-version>@<chart-digest> \
  -n mcp-tunnel \
  -f values.yaml > rendered.yaml
```

After reviewing the file, the engineer applies it and watches the rollout. Kustomize could apply it instead.

```bash
kubectl apply -f rendered.yaml
kubectl -n mcp-tunnel rollout status deployment/mcp-tunnel
```

Finally, the chart version and digest are saved beside `values.yaml`, since each future change depends on them.